**Data events: the default class for remaining actions**

A Data event, in CloudTrail's classification of Claude Platform on AWS actions, is a high-volume, data-plane operation. Any action that CloudTrail does not treat as a Management event falls here. The class takes in inference, batch, model, file, skill, user profile, and usage and cost actions. Claude Managed Agents actions are included as well, apart from vault and webhook actions, which are Management events.